**Who decides the replacement model: Anthropic or the developer?**

Either can, on the Claude Messages API. A developer who wants control supplies an ordered list of no more than three models, all drawn from those permitted as fallbacks for the requested model, and the API works down it until one responds without declining. A developer who prefers to delegate passes the string `"default"`, which follows Anthropic's recommendation for the category of the refusal; where no recommendation exists, the refusal stands. Both choices are values of `fallbacks`, the field behind server-side fallback (beta, sent with `server-side-fallback-2026-07-01`).